**Q: Here's an odd one. Our customer's domain is on Anthropic's ZDR eligibility list, but next to a legal name that isn't the company we signed with. Eligible or not?**

Not through the list. For zero data retention (ZDR), a domain match counts only when the legal name on the list is the company that has the agreement with you. The other outcomes follow the same logic. If only the legal name matches, the customer is eligible after you verify that it's the company holding your agreement. If nothing matches, the customer isn't eligible through the list. The list isn't the only route, though: if Anthropic has approved eligibility criteria for you in writing, you can apply them to customers who don't match.